**Q: I handle my small company's IP myself and have no attorney. Where does ip-legal suggest I look for one?**

For a non-lawyer without regular attorney access, the cold-start-interview skill in the ip-legal plugin of Anthropic's claude-for-legal repository names your professional regulator's referral service as the fastest starting point. That is the state bar in the US, the SRA or Bar Standards Board in England & Wales, the Law Society in Scotland, Northern Ireland, Ireland, Canada or Australia, or your jurisdiction's equivalent. The skill says many offer free or low-cost initial consultations. For IP specifically, it says the ABA IP section and state IP law associations (US), CIPA/ITMA (UK) and equivalent bodies elsewhere have referral lists. Small businesses are also pointed to local law school IP clinics for clearance and policy work.